**For my Claude API federation rule, matching only the Google service account's email seems cleanest. Why bother with that long number in `sub`?**

Match both. In Workload Identity Federation (WIF), the federation rule checks claims in the Google identity token, where `email` is the human-readable service account address and `sub` is the account's opaque numeric unique ID. Google never reuses that ID. If someone deletes the service account and a new one is later created with the same email, pinning `sub` protects your rule. The rule's `match` block looks like this:

```json
{
  "audience": "https://api.anthropic.com",
  "claims": {
    "sub": "104892101234567890123",
    "email": "inference-worker@my-project.iam.gserviceaccount.com"
  }
}
```

Look up the ID with:

```bash
gcloud iam service-accounts describe inference-worker@my-project.iam.gserviceaccount.com --format='value(uniqueId)'
```